After creating a new area on Claude Platform for a sports-highlights captioning tool, the CTO sees it right away, and so does the accountant. The three programmers who will build the tool cannot get in, although they all belong to the organization.

The area is a workspace, and organization roles decide who enters automatically. Organization admins get the Workspace Admin role in all workspaces, and organization billing members get the Workspace Billing role. That explains the CTO and the accountant. Members with the organization user or developer role must be added manually to each workspace, so the three programmers need to be added to this one. The default workspace is different: it has no member list, and access follows the organization role. Workspace roles work differently on Claude Models on Google Cloud (Anthropic managed) and Claude Platform on AWS.